**Position of the prompt cache miss after thinking is stripped**

The cache miss caused by stripped thinking has a fixed starting point: the earliest thinking block that was removed. Stripping means the Claude API drops earlier reasoning blocks when a user message other than a tool result arrives. It is the default on Claude Haiku 4.5 and, on platforms that still serve them, Claude Sonnet 4.5, Claude Opus 4.1, Claude Opus 4 and Claude Sonnet 4. With three earlier thinking blocks in the history, messages miss from block one, not from block three. The cached tools and system prompt are kept.